**When to start a new chat in a moved Claude Science project**

Two problems in a project added from the Claude Science app share one remedy, which is opening a new chat inside that project in Claude. The first is needing to use a file over 30 MB that came over. The second is finding memory switched off in a chat that was moved. Even when memory is on, a moved chat gives Claude read-only access to project memory: Claude can consult it but can't add entries. New chats in the project are where Claude uses the moved project memory.